**Reading the agent's join PIN from a Zoom Cobrowse SDK event**

An agent joins a Zoom cobrowse session with a PIN, and each session has a unique ID. Code that uses the Zoom Cobrowse SDK can read both from the session object handed to an event callback, as `session.pin` and `session.sessionId` respectively:

```javascript
cobrowse.on('sessionStarted', (session) => {
  // session.pin - PIN for agent to join
  // session.sessionId - Unique session ID
});
```

According to the Zoom plugin's API reference in Anthropic's `knowledge-work-plugins` repository, the event that delivers this object is `sessionStarted`.